The `usage.iterations` field shows the summarization call that Claude API compaction makes. Compaction is the server-side edit that summarizes a conversation so work can continue, and producing the summary is a call billed like any other request. Anyone weighing what compaction saved on a session needs to count that call as a cost, and this field is where it appears.